"Duplicate means done" is the shortcut in a ski resort group's config tool: whenever a host rule is refused as already present, the tool prints a green check. That check is misleading after an edit, because the old rule is still in force.

The refusal is `domain_already_exists` (status `409`) from the Claude Tag API, a beta limited to Claude Enterprise organizations and called with `anthropic-beta: experimental-claude-tag-2026-10-21`. It means that the Bundle has another domain entry, a rule that allows or blocks hosts, with the same `match` and `action`. The right reaction depends on the request:

* **After an add:** Use the existing entry, which has the same effect.
* **After an update:** Your entry still allows or blocks what it did before. If the existing entry replaces it, delete the one that you tried to update.

In both cases, `error.details.domain_id` holds the existing entry's ID.